**Design note: how the Agent SDK Workshop repository is laid out**

The anthropics/agent-sdk-workshop repository holds hands-on materials for building production agents with the Claude Agent SDK for Python. Its defining trait is that the exercises need no code writing. A participant's work consists of three activities: flipping switches, picking from component lists and writing prompts.

The material sits in four directories:

```
01-guided-demo/
02-breakouts/
extend/
docs/
```

`01-guided-demo/` contains one agent in four stages. This is where switch flipping happens: the participant changes a toggle in `config.py`, runs the agent again and watches it improve.

`02-breakouts/` is Part 2 of the workshop, and it is where picking components and writing prompts come in. A breakout is a use case for which the participant assembles an agent. The available library has 19 pre-built tools across 6 categories, along with 6 sub-agents. Every breakout has a `config.py`, and that file is the place both to choose what gets enabled and to write the system prompt.

`extend/` serves people who finish early. It offers recipes for adding tools, sub-agents and breakouts of their own, beyond the pre-built set.

`docs/` is the reference area. It includes a cheat sheet that puts every SDK pattern on one page, an FAQ and a troubleshooting guide.